# Questions and answers: MCP clients and authorization servers

These answers cover the Model Context Protocol (MCP) specification, version 2026-07-28. An issuer URL is the identifier from which a client builds an authorization server's well-known metadata URLs.

**Does MCP have its own well-known suffix for authorization server metadata?**
No application-specific suffix is defined. MCP uses `oauth-authorization-server`, the default from RFC 8414 Section 3.1.

**The issuer is `https://auth.example.com`, with no path. Which URLs must a client try?**
Two of them:

1. `https://auth.example.com/.well-known/oauth-authorization-server`, for OAuth 2.0 Authorization Server Metadata.
2. `https://auth.example.com/.well-known/openid-configuration`, for OpenID Connect Discovery 1.0.

Issuers with a path component, such as `https://auth.example.com/tenant1`, follow a different list of three endpoints.

**A metadata document came back successfully. Can the client use it right away?**
Validation comes first, under RFC 8414 Section 3.3 or OpenID Connect Discovery Section 4.3. The `issuer` in the document must be identical to the issuer identifier used to construct the URL. If a client fetches `https://attacker.example/.well-known/oauth-authorization-server` and finds `"issuer": "https://honest.example"`, it must reject the document.

**An MCP server lists two entries in `authorization_servers`. Can one registration serve both?**
A client must not assume so. That field of the server's Protected Resource Metadata document (RFC 9728) lists independent OAuth 2.0 authorization servers, and RFC 6749 Section 2.2 makes a client identifier unique to the server that issued it. Client credentials and tokens must be kept separately for each authorization server.